**Session: meaning of the term and its four states**

A session, in Claude Managed Agents, is a running instance of an agent inside an environment. The agent is the persisted configuration (model, system prompt, tools), and the environment is the template used to provision the container where tools execute. The session's `status` field is a string that holds exactly one of four values at any moment: `idle`, `running`, `rescheduling` or `terminated`. No `error` value exists in that set, because errors arrive as `session.error` events in the stream.